Finishing work in a session does not erase the record of it. Claude Managed Agents (beta) treats sessions as stateful resources, so transcripts persist up to the moment you delete them. Keep this in mind when you check the feature against zero data retention: Managed Agents falls outside ZDR. The one case that does qualify combines a self-hosted deployment with the arrangement called Legacy ZDR.